Two outcomes are possible when a briefing agent reviews mock account A-2201, Pelledryn Data Sciences: it reports strong numbers and an "easy renewal", or it locates the sponsor-departure note, checks it against the playbook and raises a flag. The exercise attributes the difference to the prompt, linking the shallow result to "Summarize the account" and the thorough one to "Check every interaction against the risk playbook before assessing health". This lesson comes from the Account Intelligence Agent breakout in Anthropic's `anthropics/agent-sdk-workshop`.